The JQL-like filter syntax in the Canopy build plan (Anthropic's archived repository anthropics/riv2025-long-horizon-coding-agent-demo) is the query language for advanced search in the Canopy project management app. It matches project, type, status, priority, assignee, sprint, epic and labels with `=`. `EMPTY` selects unassigned issues and `ACTIVE` the current sprint, while `~` performs full-text search. Relative dates, absolute dates and numeric comparisons are also supported.

```
project = "CAN"
status = "In Progress"
assignee = EMPTY
sprint = ACTIVE
text ~ "search term"
created >= -7d
due < 2024-01-15
storyPoints > 5
```